**Four misreadings of Claude's developer options in government, corrected**

Similar product names make it easy to confuse which Claude tools run inside a FedRAMP environment. FedRAMP is a certification for cloud services, and the corrections below follow Anthropic's Claude for government page.

**Misreading: Claude Platform on AWS is FedRAMP authorized because it involves AWS.**
Anthropic counts Claude Platform on AWS as part of the Claude API from Anthropic, and that API is not FedRAMP authorized today. The AWS route that reaches FedRAMP High is Amazon Bedrock in AWS GovCloud.

**Misreading: AWS is the only way to use the Claude API at FedRAMP High.**
Google Vertex with Assured Workloads is also FedRAMP High. Anthropic tells customers who need a FedRAMP environment to use Bedrock or Vertex.

**Misreading: Claude Code is missing from Claude for Government, or runs outside its boundary.**
Claude Code is now included in the Desktop app for Claude for Government, which is Anthropic's FedRAMP High product. Sign-in for Claude Code passes through the FedRAMP High boundary, and so does inference.

**Misreading: users of Claude for Government must pick between Claude and Claude Cowork.**
Claude Cowork is now simply called Claude, a change Anthropic says means people don't have to choose where to get work done. Claude for Government has this update.